The key is valid, yet a travel-insurance quote tool gets rejected whenever its developer calls the Claude API with the `ant` CLI through the company gateway. The gateway's operators explain that it reads the key only from `X-Api-Key`.

The mismatch arises because `ant` sends the API key in the `Authorization` header. The fix has two parts. Add an `X-Api-Key: <key>` line to `ANTHROPIC_CUSTOM_HEADERS`, the variable for custom headers. Also unset both credential variables so that the CLI doesn't send `Authorization` too:

```bash
unset ANTHROPIC_API_KEY ANTHROPIC_AUTH_TOKEN
ANTHROPIC_CUSTOM_HEADERS="X-Api-Key: <key>" ant models list
```

This requires the latest `ant` and isn't available on Claude Models on Google Cloud (Anthropic managed). With `--profile`, the `X-Api-Key` line is ignored unless a key or token is piped to the command.